A ski resort operator on Claude Enterprise wants a printable handout of one claude.ai chat in which staff planned the lift maintenance schedule. The handout needs a header with the title, owner and date, followed by the conversation. The developer assumed that this takes two requests plus a sort.

The Compliance API's Get chat messages endpoint covers it with one request. The response holds the chat's metadata, such as `name`, `user`, `model` and `created_at`, alongside a `chat_messages` array that is already sorted by `created_at`. With `limit` omitted, every message comes back in that single response.

```bash
curl --fail-with-body -sS \
  "https://api.anthropic.com/v1/compliance/apps/chats/claude_chat_01H5CWunD7RpVJ5bHa8RCkja/messages" \
  -H "x-api-key: $ANTHROPIC_COMPLIANCE_ACCESS_KEY" \
  -H "anthropic-version: 2026-10-21"
```

The endpoint is available only to Claude Enterprise organizations. It needs a Compliance Access Key with the `read:compliance_user_data` scope, and an Admin API key gets 403 Forbidden.